Jailbreak mitigation stops users of a Claude customer support chatbot from exploiting model vulnerabilities to produce inappropriate content. Harmlessness screens and input validation are two methods for it. A companion guardrail, increasing output consistency, handles a separate concern: it prevents Claude from shifting style or stepping out of character, including in interactions that are long and complex.